Staff at a travel agency ask Fatima, their developer, whether the booking agent can answer a follow-up message while it is still waiting on a tool call. She wants to check how each Claude Managed Agents deployment is set up.

The `anthropic_beta_deployments` data source of the Anthropic Terraform provider exposes this in `async_tools`, a read-only attribute on every entry in `items`. It shows whether the agent can keep working and respond to messages while its tool calls run. The setting applies to each session created from the deployment, and it has two variants, `enabled` and `disabled`.

```hcl
data "anthropic_beta_deployments" "booking" {
  agent_id = var.agent_id
}

output "async_tools" {
  value = { for d in data.anthropic_beta_deployments.booking.items : d.id => d.async_tools }
}
```

Fatima reads the output for each deployment of the booking agent.